**Adding my first Claude Tag domain entry over plain HTTP, no SDK**

*Could someone show the URL and a working body? I have the Bundle's ID.*

Send a `POST` to the Bundle's `/domains` path:

```
POST https://api.anthropic.com/v1/organizations/claude_tag/bundles/{bundle_id}/domains

{"match": {"hosts": ["example.com"]}, "action": {"type": "allow"}}
```

Both objects are required. `match` selects which requests the entry applies to, and `action` says what to do with them; swap in `{"type": "block"}` for a block entry. Authenticate with an Enterprise Admin API key and include the Claude Tag API headers. The response contains the entry you just added. This API is in beta, and only Claude Enterprise organizations have access to it.